Worried that finished conversations would vanish, the author of a pub-quiz generator wrote a script that races to copy each agent run's record the moment the run ends. Weeks later he notices that the originals are all still there, and he wonders whether the hurry was ever needed.

It was not. His generator uses Claude Managed Agents (beta), where each run takes place in a session. Sessions are stateful resources, and their transcripts persist until you delete them. The end of a run does not remove the transcript, so the copy can happen at any point before he deletes it. The reverse also holds: if he wants old quiz runs gone, he has to delete them himself.

The retention status fits this behavior. Managed Agents is not eligible for zero data retention (ZDR), except for self-hosted Managed Agents under Legacy ZDR.